**Q: Am I right that the Eksplane plugin's deploy skill won't apply production changes by itself?**

That matches how the Claude marketplace listing describes it. The deploy skill in the Eksplane plugin applies Eksplane changes and ships an application release, and it treats production differently from other environments. It starts by previewing with the deploy scripts. Non-production changes it applies, while production is handed to the operator. After that, it runs the CodeBuild image build before the release. A change aimed at production therefore goes to the operator, and the image build comes ahead of the release step.